Hana is building a dashboard tile that tells her infrastructure team whether Anthropic is keeping up with each identity provider's signing keys. For one provider the data comes back empty, and she is unsure whether to paint it red.

The field she wants is `poll_status` on a federation issuer, the Claude API (beta) object for an OIDC provider trusted in workload identity federation. It gives the live state of Anthropic's JWKS (JSON Web Key Set) polling, with values such as `consecutive_failures`, `last_fetched_at` and `next_poll_at`. It is populated on both single-issuer retrieval and list responses, archived issuers included, so a list response can feed the tile.

A null value need not mean trouble. `poll_status` is typically null for issuers with inline keys, which are not polled, and also when the status is temporarily unavailable or polling has not started yet.